An extra checkout turned up beside Rafael's repository. His setup script for isolated working copies had logged nothing, and the session history showed that Claude had typed `git worktree add` as an ordinary shell command.

This is expected in Claude Code. Rafael's script is a WorktreeCreate hook, which runs when Claude Code itself creates a worktree, for example with `claude --worktree` or the `EnterWorktree` tool. A worktree that Claude adds by running `git worktree add` through the Bash tool doesn't trigger it.

To see or stop that command, Rafael needs a different event: a `PreToolUse` hook, one of the events that fire on tool calls inside the agentic loop, configured with the `Bash` matcher. His handler can then inspect the command and block it when it is a `git worktree add` that he doesn't want.